# Streaming input in the Claude Agent SDK

An agent session does not have to end after one prompt. With *streaming input*, the Claude Agent SDK holds a session open while it runs, and the application can deliver further messages to it. Two more abilities come with this mode: a message can have images attached, and a response can be stopped partway through so that Claude can be pointed in another direction.

The term describes traffic going from the application to Claude. It does not describe how Claude's output is displayed. Showing a response as it is generated is treated separately, as streaming responses in real time.

## How messages enter the session

In the Python SDK, the application opens a `ClaudeSDKClient` and hands every message to `client.query()`. What it passes depends on the message. A string serves for text, while a message with an image is supplied through an async generator that yields user message dicts.

```python
async with ClaudeSDKClient() as client:
    await client.query("Explain in two sentences what a message queue does.")
    async for message in client.receive_response():
        print(message)
```

The TypeScript SDK uses an async generator of `SDKUserMessage` objects as the `prompt` of `query()`.

## When a message arrives mid-response

Because the session stays open, an application can send a message while Claude is still working. A message sent during tool calls is not seen immediately: it reaches Claude after those tool calls finish. Claude then replies to the new message and the earlier one in a single response. The exception is a turn that ends first, in which case Claude begins a new turn for the new message. Two messages can therefore yield either one response or two, depending on when the second was sent.